**What Microsoft's icon service receives from Claude for PowerPoint**

Microsoft's icon service can receive search words written by Claude, and those words may reflect the user's presentation or conversation. The user's email address and account are left out of the request. The words travel from the add-in to `pivot.claude.ai`, an Anthropic domain, and from there to Microsoft. This flow exists only for users signed in with a Claude account whose inference goes to `api.anthropic.com`. The Claude for PowerPoint feature behind it is icon search.